"Can we roll this back if we change our minds?" asks the tech lead of a beekeeping log app on Claude Platform. Her team deploys everything behind switches that flip on and off, and she assumes that encrypting Claude's stored data with the company's own key will work the same way.

It does not. With customer-managed encryption keys (CMEK), the team creates a key in AWS KMS, Google Cloud KMS, or Azure Key Vault, and Anthropic uses it to encrypt certain data at rest. Attaching that key is a one-way step: afterward it cannot be taken off, and a different key cannot be put in its place. The team can still rotate the key, audit its use, and remove Anthropic's access, but the choice of key service and key has to be settled before anyone attaches it.